Reading a version bump to judge upgrade risk depends on knowing the package's rules. For the official C# client of the Claude API, a minor bump may carry an incompatible change in two cases. The first concerns internals that code can technically reach but that were not intended or documented for outside use. The second concerns changes that the vast majority of users are not expected to be affected by in practice. Those two exceptions qualify the SemVer 2.0.0 conventions that the `Anthropic` NuGet package, the Anthropic C# SDK, otherwise generally observes.